A board-game companion app sends the same long rulebook to Claude Opus 4.8 with every player question. The developer notices that he pays the full $5 per million input tokens for identical text again and again.

Prompt caching fits this pattern: content is written to a cache, and later requests read it at a lower rate. On Claude Opus 4.8 the prices per million tokens (MTok) are:

| Operation | Price |
| :---- | :---- |
| 5-minute cache write | $6.25 / MTok |
| 1-hour cache write | $10 / MTok |
| Cache read | $0.50 / MTok |

Both writes cost more than ordinary input, and reads cost a tenth of it. For a 100,000-token rulebook, plain input costs $0.50, a 5-minute write $0.625, a 1-hour write $1.00, and each read $0.05. These rates belong to Claude Opus 4.8; cache read pricing differs by model.